DomusAI is the internal AI assistant of Alter Domus, a private markets fund administrator, and was built with Claude. Every employee can use it to search the company's trusted knowledge, draft and review documents, and get answers to policy, reconciliation and process questions, all against their own documents and inside the platform's guardrails. Anthropic's case study reported that DomusAI reached 95% of Alter Domus employees, 51% of them daily.